**A download link with a password in it**

If a driver reports a download URL that embeds a username and password, Claude reads both. The same goes for `data:` contents and `file:` paths, in tab URLs and `navigate` results too, because these URLs are never parsed. What does happen is light cleanup: trimmed ends, spaces in place of control characters such as line breaks, and a cutoff at 4,096 characters. This is the behavior of the beta browser toolset in Anthropic's Python and TypeScript SDKs.